"So every patient message disappears the moment Claude answers?" asks the product manager of a sleep-clinic follow-up app. The developer had assumed so too, and was about to write that into the architecture notes for their Claude API integration.

That describes a different arrangement. Legacy zero data retention (Legacy ZDR) is about storage: Anthropic does not keep prompts or responses at rest once the API response is returned, except where needed to comply with law or combat misuse. HIPAA readiness, the arrangement for protected health information (PHI), does not require immediate deletion. It applies a broader set of privacy and security safeguards than ZDR: encryption, access controls, and audit logging that protect PHI throughout its lifecycle. The notes should list those three safeguards and make no claim of instant deletion.